**Default-off capabilities on Claude Enterprise plans**

Default-off capabilities are features that start out turned off on Claude Enterprise plans. They are:

- Skills, and by dependency Skill creation and Skill sharing (both public and within the organization)
- Code execution and file creation
- Claude Design, Claude Slides, and Claude Docs (in Organization settings > Artifacts)
- Standalone Claude Design at claude.ai/design
- Claude in Chrome

Because some features that are on by default on Team plans may be off by default on Enterprise, admins should check the configuration after migrating from Team.